# How to check whether the Compliance API is enabled for your organization

The Claude API answers this question through Get Compliance Settings, a `GET` request to `/v1/organizations/compliance_settings`. It retrieves your organization's Compliance Settings, the resource that shows whether the Compliance API is turned on. These steps use curl against `api.anthropic.com`.

**1. Put your key in the environment.** The command below reads it from the variable `ANTHROPIC_API_KEY` and passes it as a bearer token in the `Authorization` header.

**2. Send the request.**

```bash
curl https://api.anthropic.com/v1/organizations/compliance_settings \
    -H 'anthropic-version: 2026-10-21' \
    -H "Authorization: Bearer $ANTHROPIC_API_KEY"
```

The `anthropic-version` header takes a string and is optional on this endpoint. The command includes it with the value `2026-10-21`.

**3. Read the response.** When the call succeeds with status 200 and the Compliance API is enabled for the organization, the body is:

```json
{
  "state": {
    "type": "enabled"
  },
  "type": "compliance_settings"
}
```

Two keys are named `type`, and they mean different things. The outer one, `"compliance_settings"`, labels the returned object. The inner one, inside `state`, carries the answer, and here its value `"enabled"` says that the Compliance API is on for the organization.